A litigation manager at an insurer pulls a rundown on a case that nobody has logged anything about for seven weeks. He needs to know that the picture may be old before he repeats it in a meeting.

The `matter-briefing` skill in the litigation-legal plugin of Anthropic's claude-for-legal repository checks for this. If the matter's `last_updated` is more than 30 days old, the skill tells Claude to do two things. First, it flags the briefing as stale at the top, on this header line:

```markdown
**Last updated:** [date] [flag ⚠️ STALE if >30d]
```

Second, it suggests running the update command after the meeting to capture whatever is discussed:

```
/litigation-legal:matter-update [slug]
```

Here `[slug]` is the matter's short name. Seven weeks is past the threshold, so his briefing should carry both the flag and the suggestion.